**Choosing how visible a Claude Code skill is**

To keep a skill for your own typing as `/name` while Claude can't see it, use `"user-invocable-only"`. If Claude should know the name but not read the description, pick `"name-only"`. Removing the skill from Claude's view and from autocomplete takes `"off"`, and full visibility for both you and Claude is `"on"`. Marketplace-installed plugin skills are managed through `/plugin` instead. These four values go under a skill's name in the Claude Code setting `skillOverrides`.

```json
{
  "skillOverrides": {
    "legacy-context": "name-only"
  }
}
```